Multimodel strategies are Claude Platform architectures that bring a second model into a workload. Their purpose is to apply frontier intelligence to the hard tail of tasks while the remaining tasks avoid frontier rates. They address a weakness of relying on a cheaper Claude model alone: the tasks it fails decide the bill. Each failed task bills its own tokens, then the retry, then whatever the failure costs downstream.